Cache duration for Claude prompt caching comes in two lengths, the 5-minute default and 1 hour, and the cheaper choice depends on how often a turn follows a pause. With 1 turn in 10 arriving after a pause, Anthropic measured the 5-minute default at 54% more. With 1 turn in 20, the two cost about the same. The 1-hour duration has no quality cost, and on earlier models it stayed warm after a pause.